Rafael builds container images that hold both an agent application and the Claude Code command-line tool. He keeps a hand-edited table that pairs each SDK release with a CLI version, and the table drifts out of date after upgrades.

The Claude Agent SDK for TypeScript publishes this pairing itself. Version 0.2.6 added a `claudeCodeVersion` field to the SDK's `package.json`, so that the compatible Claude Code CLI version can be determined programmatically.

Rafael changes his build script to open the `package.json` of the installed SDK package, not his own application's file, and read `claudeCodeVersion`. The script then uses that value to choose or check the CLI version in the image. The field arrived in 0.2.6, so his script needs a fallback for any project pinned to an older SDK release.